How often a skill ran is a different question from how many people ran it: one member who activates a skill ten times adds ten uses and one user. Claude Enterprise organizations read the user figure from `distinct_user_count` and the use figure from `invocation_count`, both returned by Get Skill Usage, the beta Claude API endpoint `GET /v1/organizations/analytics/skills` (`read:analytics` scope). Use totals are additive across days, so a `starting_date`/`ending_date` request returns the window's sum already computed. A null `invocation_count` means the organization does not have invocation reporting enabled.